# Code review: an AD FS configuration for Claude Desktop on 3P

A colleague submitted this identity-provider object for Claude Desktop on third-party (3P), version 2.7032.0 or later. The gateway validates tokens as an OAuth resource server, and the provider is AD FS.

```json
"inferenceIdpOidc": {
  "clientId": "<client-id>",
  "issuer": "https://<adfs-issuer>",
  "resource": "llm-gateway",
  "appendOfflineAccess": false
}
```

**Token type is missing.** `bearerTokenType` defaults to `id_token`, whose audience (`aud`) is `clientId`. A gateway that validates as a resource server needs `access_token`, and that token's audience must be the gateway. The omission also conflicts with `resource`, which should be used only with `access_token` and a provider that supports RFC 8707.

**The `resource` value will not match.** For AD FS it must be one of the relying-party trust's identifiers. The app sends a value without a scheme as `https://<value>`, so `llm-gateway` goes out as `https://llm-gateway`, and a bare GUID would fail the same way. Add an `https://…` or `urn:…` identifier to the trust and enter it here. Users must sign in again after `resource` changes. An Entra ID configuration would leave the attribute unset.

**Why is `appendOfflineAccess` off?** Its default of true adds `offline_access` in access-token mode, so the provider returns a refresh token and the app can refresh silently. Disable it only if the authorization server rejects that scope as unknown, and then add the server's own refresh-token scope to `scopes`. The submission reports no such rejection.

Suggested revision:

```json
"inferenceIdpOidc": {
  "clientId": "<client-id>",
  "issuer": "https://<adfs-issuer>",
  "bearerTokenType": "access_token",
  "scopes": "<gateway-api-scope>",
  "resource": "urn:example:llm-gateway"
}
```